Before a recurring agent in Claude Managed Agents (beta) can use async tools, its models must support them; otherwise the request fails with a 400 error. That check happens on enabling them and again whenever the agent is changed while they remain on. Runtime and token costs per run can also rise. To proceed, create or update the scheduled deployment with `{"type": "enabled"}` as the value of `async_tools`, named `AsyncTools` in C# and Go and `asyncTools` in Java and PHP.